Reading registration questions in Zoom Events, whether those set for a whole event or those for one ticket type, is covered by the same classic OAuth scopes as listing the ticket types themselves. In `classic-scopes.md`, shipped with the Zoom plugin in anthropics/knowledge-work-plugins, these three listing APIs appear under `zoom_events_ticket_types:read` and under its `:admin` form, `zoom_events_ticket_types:read:admin`.